**Does the effort level change how often Claude Opus 4.8 calls tools? I thought it only affected cost and speed.**

It affects tool usage as well. Claude Opus 4.8 tends to favor reasoning over tool calls, and in most cases that produces better results. When you want more tool calls, raising the effort parameter, which trades intelligence against token spend, is a useful lever, especially in knowledge work. At `high` or `xhigh`, the model shows substantially more tool usage in agentic search and coding. If your search or coding agent runs at `medium` or `low` and rarely reaches for its tools, try moving it up to one of those levels.